**Q: I'm new at my company and was trying to get some Claude Code plugins set up. It says the marketplace is "blocked by enterprise policy". Did I break something?**

The message points at your organization's policy. A marketplace is a catalog of plugins that Claude Code fetches from a git repository, a URL, or a local path. Organizations can use managed settings, the policy delivered to each machine, to decide which plugins Claude Code installs and allows. When Claude Code reports a marketplace as `blocked by enterprise policy`, one of your organization's settings is behind it.

Tell your Claude Code administrator which marketplace you tried and quote the message exactly. For an administrator who receives such a report, the next step is to identify which policy setting produced the block.